When you can't select an environment for Slack channels matched by name in Claude Tag, check the environment and the pattern. One that is limited to some members, or isn't self-hosted, can't be chosen, and neither can any environment when the pattern consists purely of wildcards. A catch-all default, reaching every channel that no rule or channel-level setting covers, belongs on the workspace or on the **Slack** page, which spans all connected workspaces. A channel rule's environment is meant for patterns like `inc-*` that include literal characters.